**If an MCP prompt list can't differ per connection, does that mean every caller has to see every prompt, regardless of permissions?**

No. Model Context Protocol (MCP) specification version 2026-07-28 allows the set of prompts returned from `prompts/list` to vary by the authorization presented on the request. A server MAY, for example, return only the prompts that the caller's granted scopes permit.

This fits with the per-connection rule because credentials are per-request input, not connection state. Two requests carrying different authorization can therefore receive different prompt lists. What the server MUST NOT do is vary the set per-connection or as a side effect of other requests on the connection. Base any filtering on the authorization that arrives with the `prompts/list` request being answered.